Running the law school clinic's communications skill without any flag logs a new entry, because `--add` is the default among its four modes; the others are `--read`, `--summary` and `--patterns`. One input cannot be skipped: the ID of the case. If a user omits it, Claude is told to ask. These rules come from `/client-comms-log` in Anthropic's legal-clinic plugin (anthropics/claude-for-legal on GitHub), whose arguments are written as:

```
[case-id] [--add (default) | --read | --summary | --patterns]
```